**Self-Test: Five Compliance API Scenarios With Answers**

**1. Two Activity Feed records have the same `created_at`. What fixes their order?**
The activity ID. The feed, which logs an organization's resource events, returns the most recent activities first and uses the ID to break timestamp ties.

**2. An administrator searches the Activity Feed for the moment a user edited a Claude Code cloud scheduled task. What turns up?**
Nothing. Creating, editing, and deleting these tasks (formerly routines) goes unrecorded, as it does for Cowork scheduled tasks, and no Compliance API endpoint lists either kind. Had the user deleted the task, the sessions started by its runs would have been deleted with it.

**3. One developer runs Claude Code through Google Cloud, and another uses a Claude Console Developer API key. Whose transcript is available?**
Neither. Sessions authenticated with that key type are not captured, and neither are sessions run through the third-party cloud platforms Amazon Bedrock, Google Cloud, or Microsoft Foundry.

**4. An organization has HIPAA readiness enabled. Can it retrieve a local Cowork session from 45 days ago?**
No. Such an organization gets local session data for Cowork and Claude Code only, and that data is stored for 30 days.

**5. An organization admin of a standalone Claude Console organization opens `platform.claude.com/data-controls/compliance` and sees a page-not-found error. Can the admin enable the Compliance API?**
Not through self-service. That error, or a page lacking the **Compliance API** section, means the organization is not eligible for self-service enablement. In an eligible organization the admin can enable it, by the same process whether the organization is for testing or production.